**The code execution tool as a requirement for Agent Skills**

The code execution tool is required whenever a Claude API request uses Agent Skills, the packages of specialized expertise that Claude applies to tasks such as creating documents. This requirement affects two parameters of a Messages API call. The `tools` list has to enable code execution, and `model` has to name a model that supports the code execution tool. In the Python SDK, the tool is enabled with this argument:

```python
tools=[{"type": "code_execution_20260521", "name": "code_execution"}]
```

Listing a Skill in `container.skills` does not replace this `tools` entry.